**Q: I'd have guessed that ranking by relevance is the very first thing Claude is told to do with search results in the enterprise-search plugin. Is it?**

Ranking comes third. In the six-step workflow of the knowledge-synthesis skill, found in Anthropic's knowledge-work-plugins repository, step 1 is Deduplicate, which merges the same information from different sources. Step 2 is Cluster, which groups related results by theme or topic. Only then does step 3, Rank, order the clusters and the items by relevance to the query. The skill's diagram words the three steps this way:

```
[1. Deduplicate — merge same info from different sources]
          ↓
[2. Cluster — group related results by theme/topic]
          ↓
[3. Rank — order clusters and items by relevance to query]
```